`graph_client_id` points a Claude for M365 manifest at your own Microsoft Entra application, and it comes into play midway through limiting the Bedrock role. Once the application is registered, add its ID in AWS to the identity provider's client ID list and to the role's trust policy, next to Anthropic's ID. In Enterprise applications, add the intended users under Users and groups, then set "Assignment required?" to Yes under Properties. Run `/claude-for-msft-365-install:setup` with `graph_client_id` set to that ID for every manifest that uses Bedrock, Outlook's included, raise each `<Version>` number, and redeploy.